Anthropic's Code Modernization Playbook lists talent acquisition and retention among three trends blocking digital transformation. It says that expertise in older systems is becoming increasingly scarce, with fewer technical professionals proficient in legacy programming languages and architectures. The guide adds that young developers graduating from computer science programs have been trained on modern languages and cloud-native architectures, which makes positions that require old languages increasingly difficult to fill.